# Annotated Listing: Copying Session Outputs to Disk With the C# SDK

Suppose a coding agent in Claude Managed Agents (beta) wrote a script and a results table to `/mnt/session/outputs/`. This listing brings them to a local folder named after the session.

```csharp
var outDir = Directory.CreateDirectory(Path.Combine("session_files", session.ID));
var files = await client.Beta.Files.List(new() { ScopeID = session.ID, Betas = ["managed-agents-2026-04-01"] });
await foreach (var file in files.Paginate())
{
    if (file.Downloadable != true) continue;
    using var download = await client.Files.Download(file.ID);
    await using var target = File.Create(Path.Combine(outDir.FullName, file.ID));
    await (await download.ReadAsStream()).CopyToAsync(target);
    Console.WriteLine($"{file.ID} {file.Filename}");
}
```

**The list request.** `ScopeID` narrows the listing to one session's files. Managed Agents methods under `client.Beta` add their own beta header, but this filter on the Files list needs `Betas = ["managed-agents-2026-04-01"]` written out beside it.

**The guard.** Any entry whose `Downloadable` is not `true` is skipped before a download is attempted.

**The download.** Listing goes through `client.Beta.Files`, while fetching goes through `client.Files.Download`, which takes the file's ID. The content is read as a stream and copied into the target file.

**The local path.** `file.Filename` holds whatever name the agent or the uploader picked, so the path is built from `file.ID`. The final line prints the ID and the filename together, which tells a reader which saved file is the script and which is the table.

**What the listing leaves to the caller.** After a session goes idle, a file can take a few seconds to appear in the list. If the results table is absent on the first pass, wait briefly and run the list request again.